A self-hosted Claude Managed Agents server may fail to locate custom files after a Docker Compose upgrade from 0.15.0 or earlier if the operator added Compose files or mounts and left old paths in place. Four edits are needed across the new `.env`, `compose.config.yaml` and Compose files. Container paths move from `/etc/cma-onprem/` to `/etc/cma-server/` and from `/run/cma-onprem/` to `/run/cma-server/`. In your own Compose files, the service `cma-onprem` becomes `cma-server`, and a relative path such as `./bin` becomes `../bin`, because the release's Compose files now sit one level down in `compose`.